Reaching people in several Claude apps doesn't take a separate submission for each app. One submission is enough, with a condition: the plugin shows up in those apps that support its contents, and the page "Compare component support by app" covers that support. This single entry shared across the apps is a listing in Anthropic's directory of plugins and connectors.